**Finding things in the Skills cookbook of anthropics/claude-cookbooks**

Financial datasets for the examples in Anthropic's Skills cookbook are kept in `sample_data/`, and the xlsx, pptx and pdf files that the notebooks generate land in `outputs/`. Helper functions for the Files API are in `file_utils.py`, custom skill development happens in `custom_skills/`, and implementation tracking is in `docs/`. The lessons themselves are three progressive notebooks: `01_skills_introduction.ipynb`, `02_skills_financial_applications.ipynb` and `03_skills_custom_development.ipynb`, of which the cookbook's CLAUDE.md labels the last two as work in progress. All of this is under `skills/` in the anthropics/claude-cookbooks repository.